Members of a Claude Team organization who want to keep Cowork tasks on their computers should type "/export" in each one before February 1, 2027. That is the day separate chat and Cowork are retired and the organization is moved to unified Claude. Having saved Cloud code execution and file creation as off doesn't prevent the move; the setting will be on regardless. What owners retain is the ability to restrict network access, connectors, scheduled tasks, and Computer access. The deprecation date doesn't apply to organizations that have zero data retention.